# Glossary: the four client settings of Claude Models on Google Cloud (Anthropic managed)

Claude Models on Google Cloud (Anthropic managed) is the Claude API, run by Anthropic and reached through a Google Cloud project. Its SDK client, which is in beta (`AnthropicGoogleCloud` in Python), needs four settings. For each of them, a value passed when the client is created beats the environment variable.

**Project ID.** This is the Google Cloud project named in the request URL. An explicit `project` argument comes first. Without it, the client reads `ANTHROPIC_GOOGLE_CLOUD_PROJECT`, then `GOOGLE_CLOUD_PROJECT`. The last resort is the project reported by Application Default Credentials (ADC, where the client gets its Google token), and that works only for credential types that carry a project.

**Workspace ID.** This identifier starts with `wrkspc_` and names a workspace in your Anthropic organization. Pass it as `workspace_id` or export `ANTHROPIC_GOOGLE_CLOUD_WORKSPACE_ID`. If both are missing, the client raises an error unless you set the base URL yourself. Three route groups need no workspace ID: organization-level routes, user profile routes and those under `/v1/compliance/`.

**Location.** This segment of the URL comes from `ANTHROPIC_GOOGLE_CLOUD_LOCATION`, or from `--google-cloud-location` in the `ant` CLI. It defaults to `global`, and `global` is where it should stay.

**Base URL.** This is the prefix to which Claude API paths are appended. You can set it with `ANTHROPIC_GOOGLE_CLOUD_BASE_URL`. Left unset, it is built from the other three settings, and the latest client version decides request by request between a form that contains the workspace and a form that contains `claudeOrganization` instead.

In this Python client, the first two settings are explicit and the last two keep their defaults when their variables are unset:

```python
from anthropic import AnthropicGoogleCloud

client = AnthropicGoogleCloud(
    project="my-project-id",
    workspace_id="wrkspc_01AbCdEf23GhIj",
)
```